Which Claude model accounts for most of an organization's Claude Code tokens and estimated spend? How many sessions, commits and pull requests did Claude Code produce, and how many lines of code did it add or remove? At what rate were Edit, MultiEdit, Write and NotebookEdit actions accepted versus rejected? All of these questions can be answered from the daily metrics reported by the Claude Code Analytics API at `/v1/organizations/usage_report/claude_code`.